The platform team at an airline injects secrets into containers as environment variables and has issued a single token for Amazon Bedrock, with no AWS access keys. A Java developer writing a crew-scheduling helper needs the Claude client to pick it up without the token appearing in code.

Bearer token authentication fits. In Anthropic's Java SDK, Bedrock is a backend plugged into the client builder, and `BedrockBackend.fromEnv()` reads the token from `AWS_BEARER_TOKEN_BEDROCK`:

```java
import com.anthropic.bedrock.backends.BedrockBackend;
import com.anthropic.client.AnthropicClient;
import com.anthropic.client.okhttp.AnthropicOkHttpClient;

void main() {
    AnthropicClient client = AnthropicOkHttpClient.builder()
        .backend(BedrockBackend.fromEnv())
        .build();
}
```

The container only has to set that variable to the token. One caution applies on the `bedrock-runtime` endpoint: models numbered 4.6 or lower don't support API version `2026-10-21`, the latest SDK's default, and can return a 400 error. For those models, pin the SDK to the last major version before that API version.